**Spotting broken skill frontmatter and unknown model IDs in Claude Code**

SKILL.md files with unparseable frontmatter in a bare `.claude/skills` directory are reported, as of Claude Code 2.1.233, by running `claude plugin validate`. The release added a second diagnostic for print mode, covering requests sent with a model ID that Claude Code does not recognize. Unless the ID has been mapped with `modelOverrides`, such a request produces a line on stderr marked `[claude-code:unrecognized_model]`.